**Tightening a range with a second file backfires**

Olga maintains endpoint configuration at a manufacturer. The base settings file trusts a wide network range for Claude Code sign-in, so she added a drop-in file with a smaller range inside it. Now `/login` refuses.

The setting is `gatewayInternalNetworks` (Claude Code v2.1.268 or later), which lists organization-owned public IPv4 blocks where a Claude apps gateway may live. Claude Code validates the list at `/login`, before it contacts any gateway:

- Each entry is an IPv4 block written as its first address and a prefix from `/8` to `/32`.
- The list holds at most four blocks.
- No two blocks overlap.

Blocks from `managed-settings.json` and its `managed-settings.d/` drop-in files combine into one list, and the limits apply to the combined list. Olga's smaller range overlapped the wide one. To narrow a block, she replaces the existing entry and removes the overlapping one from the drop-in.